Simplifying a prototype, the author of a sheet-music editor's repair agent plans to ship without reusing repeated context and add it "later." Anthropic's figures show what that delay could cost. It re-priced SWE-bench Pro runs (478 problems) as if prompt caching were off, with all input tokens at the input price, and divided by the metered cost. The result ranged from 2.4 to 5.4 times. Claude Opus 5.5 came to 2.4 at `low` effort, 3.3 at `medium`, 3.8 at `high` and 5.4 at `xhigh` (one run). Claude Sonnet 5.5 came to 2.4 at `medium` and 3.1 at `high` with cache reads at $0.10 USD per million tokens, or 2.8 at `high` with the $0.20 USD launch price. Prompt caching cuts spend without touching quality, so it belongs in the first release.